**Staying involved or stepping away from a delegated task**

People who delegate work do not always want the same level of involvement. At times they want to weigh in as things progress, and at other times they have different priorities and want the job to run without them. Both cases are covered by Claude Cowork. Someone with input to give can work side by side with Claude, and someone who needs to concentrate elsewhere can leave multi-step tasks to run on a schedule.